**Q: Can a patched grader apply only to new rounds? Rerunning every old variant of our Claude app's eval sounds like a lot of work.**

A: No, but you don't have to rerun the variants either. When the grader changes in the middle of a `/claude-api hillclimb` loop, every variant gets re-graded in place from the outputs already stored for it. Hold off on overwriting the old grades until you've compared them with the new ones. That comparison answers two questions: how many cases changed grade, and whether the ranking of the variants changed. The answers decide what happens next. An intact winner with an intact lead over baseline lets the loop continue, while a flipped ranking or a lead lost in noise is grounds for proposing a restart from baseline.